On Friday, Lucas closed his terminal halfway through a database refactor with Claude Code. On Monday he starts drafting a long recap of what they had decided so he can paste it into a fresh conversation.

He can skip the recap, because Claude Code can bring back an earlier session. To resume the most recent one, he runs:

```bash
claude --continue
```

If he has started other sessions since then and needs an older one, this command opens a list to pick from:

```bash
claude --resume
```

Claude Code stores sessions locally, per project directory. Lucas should therefore run the command on the same machine and from the directory of the project where Friday's refactor took place.